After two weeks of collecting a member's records from several systems, a privacy analyst at a language-learning service has the export ready and needs a cover letter to go with it.

The access-request response template in the dsar-response skill, from the privacy-legal plugin in Anthropic's claude-for-legal repository, gives the structure for answering this kind of Data Subject Access Request. It begins with a table of the categories of personal data held:

```markdown
| Category | Source | Purpose | Retained until |
|---|---|---|---|
| [Account info: name, email] | You, at signup | Account management | Account deletion |
```

The data itself is attached, with a secure delivery note such as a password-protected archive or a secure link with expiry. The letter names the third-party processors that receive the data, by list or by link to a subprocessor page. It also tells the requester of other rights they may use, such as deletion, correction or portability, and how to request them.